For a Java build that should call the Claude API without depending on OkHttp, the relevant part of the Anthropic Java SDK is the one with the core logic. It provides the synchronous `AnthropicClient`, the asynchronous `AnthropicClientAsync` and the classes that implement them, none of which is tied to a particular HTTP client. That artifact is `anthropic-java-core`.